Resemblance between part numbers is not grounds for quoting from a routing, the operation list used to make a part. If no step of key normalization links a routing's part number to the item master, the part may have been renamed, retired or never set up there. In Anthropic's Claude for Manufacturing plugin, the `data-consolidate` skill leaves such a case without an automatic fix and lists it, together with its operations, under Class 1 as a "routing with no matching part."